# Decision guide: what the policy-lookup skill tells Claude to do in each case

The policy-lookup skill of the human-resources plugin, in Anthropic's anthropics/knowledge-work-plugins repository, sets out how Claude should respond to an employee's policy question. The instructions vary with the situation.

**Is a knowledge base connected?** The skill writes this connector as the placeholder `~~knowledge base`. If it is connected, Claude should search the employee handbook and policy documents automatically, then cite the exact document, section and page number.

**Was a relevant policy found?** If so, Claude continues through the five-step method that began with searching the knowledge base for the relevant document. The remaining four steps are to answer clearly in plain language, quote the specific policy language, note exceptions or special cases, and point to a contact for edge cases. If nothing was found, a guardrail applies: Claude should state plainly that there is no matching policy instead of guessing.

**Is it a legal or compliance question?** In that case Claude should recommend consulting HR or legal directly.

**Does the question go beyond what is documented?** The output has a place for that. Who to Contact names the person or team to approach.

**How should any answer be laid out?** It is a markdown document headed "Policy: [Topic]" with five sections in this order: Quick Answer, a direct reply of 1-2 sentences; Details, explained in plain language; Exceptions / Special Cases; Who to Contact; and Source, giving the document name, page or section. The Source section matches the guardrail that Claude must always cite the document and section an answer came from.